Natural language is the way users reach live metrics, trends and sentiment, have Boolean queries generated, manage their saved searches, and search across billions of news articles and social posts, according to a Claude marketplace listing. The product making these claims is the Meltwater MCP server, which works only for people with an active Meltwater subscription.